Replies in a bike-repair chat land as finished blocks after a pause, and the developer fakes a typing effect by revealing the text letter by letter afterward. He wants real partial output.

Event deltas in Claude Managed Agents (beta) are stream-only preview events that provide it. The server emits them only on stream connections that opt in, whether session-level or per-thread. The opt-in parameter is `event_deltas`, spelled differently by client:

- curl: `event_deltas[]`
- CLI: `--event-delta`
- Java and PHP: `eventDeltas`
- C# and Go: `EventDeltas`

A connection opened without the parameter gets no previews. The server also never persists deltas to the session's event history. When a customer reopens the chat later, the app has to rebuild the conversation from persisted events such as `agent.message`, because the fragments won't be in the history.